A game studio generates character dialogue with Claude, using a key tied to one workspace of its Claude Console organization. A developer reuses that key to fetch last month's spending from `/v1/organizations/cost_report`, and it doesn't work.

The cause is the key's scope. That endpoint belongs to the legacy Usage and Cost API, which is part of the Admin API, and keys scoped to a single workspace, including workspace keys, don't work with it. The same holds for `/v1/organizations/usage_report/messages`.

A personal key or service account key does work when it is scoped to the organization. Such a key has the permissions of its user or service account, so the developer should check what that user or account is allowed to do. The studio can also authenticate with a Console Admin API key (`sk-ant-admin01-...`) or an access token with the `org:admin` scope.